**A tool call that holds until the client answers**

A shell script reading a session's events in the Claude Managed Agents beta (`anthropic-beta: managed-agents-2026-04-01`) may see the agent request a tool and then see the call go no further. The script should inspect the event that recorded the request, whether it is an `agent.tool_use`, an `agent.mcp_tool_use` for an MCP server's tool, or an `agent.custom_tool_use`. If that event carries `"evaluated_permission": "ask"`, the call is on hold. What releases it is a reply from the client, sent as an event of type `user.tool_confirmation`.